**Q: I've been hunting for something like a `team_chat:` report scope so I can pull Zoom chat session and message reports. Surely it's under that prefix?**

It isn't. In the granular OAuth scopes reference bundled with the Zoom plugin in Anthropic's knowledge-work-plugins repository, the Team Chat report endpoints use the `report:` prefix. Two endpoints are listed, each with an `:admin` scope only:

- "Get chat sessions reports": `report:read:list_chat_sessions:admin`
- "Get chat message reports": `report:read:chat_session:admin`

The second pairing is easy to misread. The endpoint is named for chat messages, yet its scope says `chat_session`. The sessions report is the one that takes `list_chat_sessions`. Neither endpoint is shown with an unsuffixed scope.